**Q: I'm an admin on a third-party Claude Desktop deployment and I'd like the actual text of prompts and tool calls in our OTLP collector. Is that possible?**

It is, through the `otlpContentCapture` managed setting, which Claude Desktop v1.15962.0 (2026-06-25) added for third-party (3P) deployments. The setting was opt-in, and it let admins choose specific categories of content to send to their OTLP collector. The release listed these categories:

- user prompts
- assistant responses
- tool inputs
- tool outputs
- raw API request/response bodies

The content in these categories was sent unredacted, so whichever ones you opt in to arrive at your collector without redaction.